**How to configure the egress gateway on a self-hosted Claude Managed Agents server**

The egress gateway is a proxy through which sandboxes reach allowed public hosts, and it can place a vault credential's value into a request header. These steps cover the server's YAML settings.

1. Set `egress.gateway_enabled: true` (`CMA_EGRESS__GATEWAY_ENABLED`, default `false`). The server then works with the gateway and accepts `environment_variable` vault credentials. Every other `egress.*` key depends on this one, and the server won't start if one is set without it.
2. Supply the three required values. `gateway_key_file` is the path of the file holding the key that the gateway presents to the server. `ca_cert_file` is the path of the PEM certificate of the gateway's certificate authority. `gateway_proxy_address` is the `host:port` where sandboxes find the gateway's proxy port.
3. List exact public hostnames in `allowed_hostnames`. A bare name opens 443 for `https` and 80 for `http`. A name with a port opens only that port.
4. Change `swap_header_names` only if credentials travel in other headers. Your list replaces the default of `Authorization`, so repeat that header.
5. Review `gateway_listen`, the address of a second listener that serves the gateway alone. The default `:8410` binds to every interface.

```yaml
egress:
  gateway_enabled: true
  gateway_key_file: /etc/cma/gateway.key
  ca_cert_file: /etc/cma/gateway-ca.pem
  gateway_proxy_address: gateway.example.com:3128
  allowed_hostnames:
    - api.example.com
    - metrics.example.com:8443
  swap_header_names:
    - Authorization
    - X-Api-Key
```

On Docker Compose, apply the edit with `docker compose restart cma-server` from the directory that holds `compose.config.yaml`. Then confirm that `docker compose ps cma-server` reports `healthy`, since the restart command succeeds even when the server fails to start.